**Is archiving a session on self-hosted Claude Managed Agents a safe way to park it while the agent is paused? I'd like to restore it later.**

No, archiving is one-way, and you can't undo it. It also puts your files at risk: an archived session can lose `/workspace` the next time the stack runs its check, and that check can happen immediately. The safe order is:

1. Complete all the steps for stopping the session's sandbox.
2. Copy the files out.
3. Archive the session.

Permissions matter as well. With the built-in roles, if an administrator set the pause, only an administrator can archive the session while that pause lasts. The server API key counts as an administrator.